**Why bootstrap-delivered helper settings wait for user approval**

When a bootstrap server sends credential helper settings to Claude Desktop on 3P (third-party mode), they take effect only once the user approves them. The exception is a server whose address was set by machine-scoped device management, and `trustBootstrapDelivery` can override the default. The same settings apply without approval if they come from an MDM profile, the local configuration file or the Enterprise Admin Console. The rule covers `inferenceCredentialHelper`, `inferenceCredentialHelperWindows`, `inferenceCredentialHelperArgs`, `inferenceCredentialHelperTtlSec`, `inferenceCredentialHelperTimeoutSec` and `inferenceCredentialHelperSilentRefreshEnabled`, and its label is "Consent required".